**Seeing all your tasks and their runs**

*I've built up quite a few recurring jobs in Claude over time. Is there one place that lists them all and shows what already ran and what's next?*

Yes, the **Scheduled** page does both. It shows all the scheduled tasks you've created in Claude, and it lets you review upcoming runs as well as past ones. Open it by selecting **Scheduled** in the left sidebar or under **Explore**, or by going to claude.ai/scheduled-task. Each scheduled task runs as its own session, and you can review the results as you would for any other task. For example, you can look at last Monday's Slack summary and then check that the next run is coming up.